While reviewing a vendor, a security officer asks whether any outside party has checked the product against a federal security standard, and whether he can read the result. For Claude Enterprise, Anthropic's plan with enterprise-level security features, such a document exists. It is a third-party NIST SP 800-171r3 attestation titled "[Anthropic] 2026 NIST 800-171r3 Attestation Letter," and it is available under a nondisclosure agreement (NDA).

Anthropic is explicit about the letter's limits. It is not a government authorization, and it is not a CMMC certification. For that reason, customers determine its suitability themselves. The officer can obtain the letter under NDA and read it, but deciding whether it fits his organization's purpose remains his organization's job. Claude Enterprise itself is not FedRAMP authorized today.